`nullable` is an example of a schema keyword that isn't part of JSON Schema. When a Claude API request uses structured outputs or strict tool use, Claude Sonnet 5.6 returns a 400 error for most nonstandard keywords of this kind. Acceptance on Claude Sonnet 5.5 doesn't mean that a keyword is safe on the newer model. Remove or replace such keywords in schemas sent to Claude Sonnet 5.6.